**Q: I've been hunting for the Java version of Python's `until_done()` on `BetaToolRunner`. Am I missing it somewhere?**

You aren't missing anything, because the Claude Java SDK has no such shortcut. `BetaToolRunner` is the Java tool runner (beta): an iterable that executes the tools Claude calls and yields each of Claude's messages. To obtain the final message, let the iteration run until it is exhausted and hold on to the most recent message. With a `runner` created through `client.beta().messages().toolRunner(...)`, that looks like this:

```java
BetaMessage finalMessage = null;
for (BetaMessage message : runner) {
    finalMessage = message;
}
for (BetaContentBlock block : finalMessage.content()) {
    block.text().ifPresent(textBlock -> IO.println(textBlock.text()));
}
```

After the first loop ends, `finalMessage` holds the last message, and the second loop prints its text.